Two portfolios sit on an investment analyst's desk, and she wants a single number for how risky one is relative to the other. She has a volatility figure for each, and subtracting one from the other looks like a quick answer.

The platform-analytics rules in Anthropic's Claude for Financial Advisors plugin rule out that shortcut for Claude. They state that a portfolio's risk relative to another is the active risk that the connected platform reports for the pair, such as its tracking error. It is "never two volatilities subtracted." This belongs to a wider instruction to quote what the platform returns rather than recompute it. Active risk here is a figure that the platform reports for the two portfolios as a pair, so Claude is told to quote that figure and not to build one from the two separate volatilities.